Priya, a platform engineer at a logistics firm, keeps her team's infrastructure in Terraform and wants her configuration to look up which Claude models exist instead of relying on a list she pasted in by hand. The Anthropic Terraform provider covers this with the `anthropic_models` data source, which returns Claude models in a read-only `items` attribute. It takes two arguments, both optional: `max_items`, which caps how many items are fetched, and `model_lifecycle`, which filters by lifecycle stage.

```hcl
data "anthropic_models" "all" {}
```

`terraform init` installs the provider from the Terraform Registry when the configuration uses `source = "anthropics/anthropic"`. That is the only official source address; a provider installed from any other address could read her Anthropic credentials. The provider is public beta software, so breaking changes may require her to update the configuration.